A contract in the data room sits right at the dollar line the team set for review, and a busy in-house counsel hopes the software will decide whether it matters and then push the seller for better promises. The diligence-issue-extraction skill in Anthropic's claude-for-legal corporate-legal plugin does neither, and lists both among the things it does not do. It does not make the materiality call on close cases: it applies the threshold taken from the practice configuration or the deal context, and a human decides the borderline. Nor does it negotiate reps and warranties. It produces the findings that inform them. The counsel therefore decides on the borderline contract herself and can draw on the skill's findings when the reps and warranties are negotiated.